**Quiet loss of reasoning in a strict configuration**

A Claude API client configured to be strict about preserved thinking can still have reasoning dropped without a failed call. As of 2026-09-03, when Claude Fable 5.1's `thinking` blocks are replayed to Claude Opus 5, which cannot read them, the API leaves them out and answers normally. The test responsible is the model check, and it offers no setting that turns a drop into a rejection. The strict option, `"error"` mode of `prefix_mismatch_behavior`, is loud about conversation edits and not about a change of model.